**Servers look ready, but the upgrade reported a failure**

Ready servers are not a reason to continue when the command that started them failed. In a pause-preserving restore of self-hosted Claude Managed Agents on Kubernetes, resolve that failure first. The command is `helm upgrade` on the server chart, run after you halt the backup restore procedure ahead of "Start the old server" and, if the encryption key was rotated since the backup, supply both keys. Under autoscaling, that same command leaves stopped servers stopped, and the two steps for autoscaled servers apply.